A developer at a sailboat marina's berth-reservation service searches the Claude Console for a button that generates an encryption key her company controls, and finds only a form asking for an ARN. Her organization runs on Claude Platform on AWS, where customer-managed encryption keys (CMEK) are set up in two places.

The key starts in AWS. Someone creates it in AWS KMS, through either the KMS console or the AWS CLI, and copies its ARN (Amazon's identifier for the key). The rest happens in the Claude Console, reached by signing in through AWS: the key is added there and then attached to a workspace. The ARN is the item passed to whoever performs the Claude half.

She should settle on the workspace before that final step, because attaching a key can't be undone.